Files that an agent wrote to `/mnt/session/outputs` during a Claude Managed Agents (beta) session are listed in the Claude Console, as are the skills attached to that session's agents. The same place gives the container paths of mounted files, repositories, and memory stores, the memories held in each store, and what this session changed in them. Look for it in the session viewer's Inspector panel, on the Resources tab.